A marketing operations manager, Ingrid, is used to Claude checking with her before it touches anything in HubSpot. She has just set up a report to run by itself on Monday mornings and assumes the same check will happen while she's away from her desk.

That assumption needs verifying. When Claude uses a connector, the link that gives it access to a tool like HubSpot, it asks for approval before an action such as saving a draft or changing a record, depending on the user's permission setting. Scheduled tasks in Claude are handled separately: they have their own approval mode, and a newly created one may be set to act without asking.

Ingrid should open the Monday task right after creating it and look at its mode. The same check applies to each scheduled task she adds later.